**Last week I mentioned to Claude in our Slack channel that we like reports as tables. Today, in a new thread, it ignored that. Doesn't it remember everything we say?**

No. Claude Tag, which is Claude working in Slack, chooses for itself what is worth saving to channel memory, and a passing remark may not make the cut. Later threads then behave as if you never said it. If you want an instruction to last, tell Claude explicitly to remember it:

```
remember for this channel: always post reports as a table
```

Afterward, ask Claude what it remembers about the channel. Its answer shows you whether the instruction was actually kept.